# Audit Checklist: Reviewing a Service's Prompt Assembly for Claude Prompt Caching

Use this checklist on a service that already calls the Claude API and needs prompt caching added or improved. A breakpoint is a `cache_control` marker that sets how far a cached prefix extends. Work through the five steps in order, and note that breakpoints are not placed until step 4.

**1. Trace the assembly path.**
- Locate the code that constructs `system`, `tools` and `messages`.
- List every input that flows into them.

**2. Label each input by stability.**
- *Never changes:* early in the prompt, before any breakpoint.
- *Changes per session:* after the global prefix, cached per session.
- *Changes per turn:* at the end, after the last breakpoint.
- *Changes per request* (timestamps, UUIDs, random IDs): eliminate it, or move it to the very end.

**3. Compare rendered order with stability order.**
- Confirm that stable content physically comes before volatile content in the rendered prompt.
- Inspect the system prompt header. A timestamp interpolated there leaves everything after it uncacheable, whatever markers are set.

**4. Place breakpoints at stability boundaries.**
- Put each marker where content of one stability level ends and a more volatile level begins, for example at the end of the global prefix.

**5. Audit for silent invalidators.**
- Go back over the list from step 1 and look for inputs that alter an otherwise stable prefix, such as a random ID that a helper function inserts into the instructions.
- Apply the per-request rule from step 2 to each one found.